Ingrid's package registry is meant to serve only coding sessions. Her verification code confirms the signature, issuer, audience and expiry of each token, and she assumes that anything passing those checks must be a Claude Code session.

That assumption leaves a gap. Claude Code self-hosted environments (public beta, Team and Enterprise plans) involve several kinds of tokens. Environment secrets, runner tokens, and work orders are signed by the same key set as the session token in `CLAUDE_CODE_SESSION_ACCESS_TOKEN`, so a valid signature can't tell them apart. They carry different roles, and the `ccr:role` claim is what separates them. Ingrid's registry must reject any token whose `ccr:role` isn't exactly `session_worker`.

In Python, where `payload` holds the claims that PyJWT decoded:

```python
if payload.get("ccr:role") != "session_worker":
    raise ValueError("token is not a session_worker token")
```